**`GET /readyz` on the self-hosted orchestrator**

`GET /readyz` is the endpoint to use for an HTTP readiness probe on the Claude Code self-hosted orchestrator, the optional autoscaling process that starts runners as sessions queue. It returns `200` when the most recent poll succeeded and `503` otherwise. The endpoint requires Claude Code v2.1.341 or later, and self-hosted environments are in public beta on Team and Enterprise plans.